**We already have Yardi configured the way we want it. If someone on my team uses the Yardi Deal Manager plugin with Claude, do our existing controls still apply?**

According to the plugin's listing in the Claude marketplace, they do. The listing states: "All interactions operate within the security and governance controls of your existing Yardi configuration." By that account, a question that someone asks Claude through the Yardi Deal Manager plugin is handled inside the security and governance setup that the user's Yardi configuration already has. The statement covers all interactions through the plugin, whether they concern deals, tenants, properties, vacancies or CRM records.